**Can I upload a passphrase-protected key for JWT auth in Claude Tag, and what else goes in the config?**

*My PEM file is encrypted, and our token URL ends in `?tenant=acme`.*

Both need to change. For an `oauth2_jwt_bearer` credential in the Claude Tag API (beta, Claude Enterprise organizations only), `private_key` must be an unencrypted RSA private key in PEM format. It's required and secret, so responses omit it. `token_endpoint`, the HTTPS URL that exchanges the JSON Web Token (JWT), is also required and can't have an IP address, username, query, or fragment. The `auth` object further requires `issuer` (the `iss` claim) and `audience` (the `aud` claim). Three fields are optional: `subject` for `sub`, `scope` for the `scope` claim, and `jwt_lifetime_seconds`, an integer for how long the JWT is valid, which defaults to 300.